Farah, a platform engineer at a grocery delivery firm, has the triggers for a weekly security scan in place. She now needs the steps inside the job and the settings she can adjust.

The sample Claude Security scheduled-scan workflow has two steps:

```yaml
      - uses: actions/checkout@v5
        with:
          fetch-depth: 0
          persist-credentials: false

      - uses: anthropics/claude-plugins-official/plugins/claude-security
        with:
          anthropic_api_key: ${{ secrets.ANTHROPIC_API_KEY }}
          model: opus
```

A comment in the sample says to keep the checkout step as it is. The second step runs the plugin with her API key and `model: opus`.

Three optional inputs appear as comments. `scan_effort` takes `low`, `medium` (the default) or `high`. `scheduled_fail_on: never` stops the job from failing on findings. `allowed_bots: github-merge-queue[bot]` names an app allowed to run the scan, because the job fails if GitHub runs the schedule as an app not named there.